A Claude Enterprise admin who wants to create groups, add or remove members, or look up custom roles from code can do so through the Admin API's user-management endpoints, which are in beta for Enterprise organizations. Those endpoints read custom roles. Tagging work can be scripted as well. Listing project tags (the beta labels used to view spend by tag), adding values to a tag's list, and setting a project's tags are all operations that the Admin API supports.